A triage reply, launch review memo, feature risk assessment or marketing-claims analysis from Anthropic's product-legal plugin is marked according to the user's role. For a non-lawyer it begins `RESEARCH NOTES — NOT LEGAL ADVICE — REVIEW WITH A LICENSED ATTORNEY BEFORE ACTING`, and for a lawyer `PRIVILEGED & CONFIDENTIAL — ATTORNEY WORK PRODUCT — PREPARED AT THE DIRECTION OF COUNSEL`. Public FAQs, customer-facing letters and marketing-side communications go outside the company, so the marking is switched off for them. Users are told to confirm the right marking for their jurisdiction and matter before distributing. The practice profile's Outputs section calls this the work-product header.